**`ant messages create`**

`ant messages create` sends a message to Claude from Anthropic's CLI, whose command is `ant`. The example passes three flags: `--model` names the model (Claude Opus 5.6, `claude-opus-5-6`), `--max-tokens` is set to 1024, and `--message` holds a role and its content. The first line below installs the CLI through a shell script.

```bash
curl -fsSL https://platform.claude.com/install/ant.sh | sh

ant messages create \
  --model claude-opus-5-6 \
  --max-tokens 1024 \
  --message '{role: user, content: "Hello, Claude"}'
```